Kenji, an Okta administrator at a game studio, wants people's level of access in Claude to follow their Okta groups. He and a colleague were made Owners by name weeks ago, so he assumes he can save his setup safely.

What he is configuring in Claude Enterprise is identity provider (IdP) role mappings, which map IdP groups to roles such as Owner. They change the lockout precaution. Once mappings are on, a direct role assignment alone won't restore access.

Before saving the mapping, Kenji should put at least two Owners, here himself and his colleague, into the Okta group that is mapped to Owner. If he skips that step and they lose access, only the Primary Owner can restore it, since the Primary Owner is never auto-removed. He should know who holds that role before he saves.